After an acquisition, a construction-estimating software maker has two Anthropic organizations. The older one handles internal projects. The newer one creates a user profile for each contractor, which is how Anthropic separates one end customer's traffic from another's. Contractor requests go through Amazon Bedrock from an AWS account to which Anthropic granted some access earlier. An admin of the older organization offers to link that account.

The offer should be declined. An AWS account or Google Cloud project is linked only to the organization that creates the user profiles, here the newer one, and an admin or owner of that organization starts the link.

The earlier grant calls for a conversation first. When an account or project already has access of its own, ask the Anthropic account team before linking. Linking can end that access, and the company can't unlink the account itself afterward.